`qa_ibes_consensus` and `qa_company_fundamentals` are two company data tools on LSEG's LFA MCP Server. `qa_ibes_consensus` returns forward-looking IBES analyst consensus estimates for EPS (earnings per share), revenue, EBITDA and DPS (dividends per share), with analyst count, dispersion and high/low ranges. `qa_company_fundamentals` returns reported company financials, covering income statement and balance sheet metrics, as historical fiscal year data.